**Should tool output in a hillclimb transcript be written as markdown, like the assistant's replies?**

No. In the hillclimb state schema (v2), which describes the `state.json` that the renderer turns into `report.html`, the format of `content` depends on the role. A transcript is a list of `Turn` entries belonging to one rep (one run of a case). Each `Turn` has a `role` and a `content` string. For `"system"`, `"user"` and `"assistant"` turns, `content` is markdown. For `"tool_call"` it holds the pretty-printed arguments, and for `"tool_result"` the pretty-printed result. Those five values are the complete set of roles.

```json
{ "role": "assistant", "content": "Here are **three** options." }
```